**Where startup, cleanup and error handling go in a Windows Zoom Video SDK app**

Startup, cleanup and error handling each have a place in the `IZoomVideoSDKDelegate` class of a Zoom Video SDK app on Windows. Starting audio/video and subscribing to self happen after a successful join, in `onSessionJoin`. Cleanup is split by scope: user resources are cleaned up in `onUserLeave`, and resources in general in `onSessionLeave`. SDK errors are handled in `onError`.

```cpp
void onSessionJoin() override {
    // Called when successfully joined session
}

void onUserLeave(IZoomVideoSDKUserHelper* helper,
                 IVideoSDKVector<IZoomVideoSDKUser*>* userList) override {
    // Called when users leave session
}

void onSessionLeave() override {
    // Called when left session (no reason)
}

void onError(ZoomVideoSDKErrors errorCode, int detailErrorCode) override {
    // Called on SDK errors
}
```